Running a two-person online furniture shop, Hanna has a mixed to-do list: sort out a crowded calendar, estimate next quarter's sales, and mock up a small tool for custom orders. She wonders whether one assistant could take on chores this different in size.

Anthropic describes Claude Duet, its proactive agent for work, as able to help across that whole range. At the simple end are administrative tasks like managing a calendar. At the complex end are building dashboards, creating financial or sales forecasts, and prototyping web apps. Hanna's three items all fall within those examples.

She can message Claude Duet in one ongoing conversation, as she would a teammate, and hand it objectives. Her work with it counts against the same plan limits as Claude and Claude Code, and more complex tasks can use more than a typical conversation.